**`ANTHROPIC_IDENTITY_TOKEN_FILE` and `CLIENT_ASSERTION_FILE` side by side**

`ANTHROPIC_IDENTITY_TOKEN_FILE` and `CLIENT_ASSERTION_FILE` each name a file containing a JWT in Linked billing, a beta on the Claude API. The first holds the federation JWT, used by SDK and CLI code acting as the operator service account. The second holds the client assertion, used for requests to `auth.claude.com`. Since the two tokens usually need different audiences, the variables should point at separate files.